**I run HR at a small company and we have outside counsel we can call. Is there a role for me when setting up Anthropic's regulatory-legal plugin?**

There is. Part 0 of the cold-start interview in the regulatory-legal plugin (from `anthropics/claude-for-legal`) asks who will use the plugin day to day and offers three answers:

1. Lawyer or legal professional: an attorney, a paralegal, or legal ops working under attorney oversight.
2. Non-lawyer with attorney access: a founder, business lead, contracts manager, HR or procurement person with an in-house or outside attorney to consult.
3. Non-lawyer without regular attorney access, handling it alone.

You fit option 2. According to the skill, the Part 0 questions "shape how the plugin works, not what it can do."